A developer running a coding agent for a warehouse-management product lowered the request's output limit to save money, yet the bill for the stronger "second opinion" model barely moved. The agent uses the advisor tool (beta, type `advisor_20260301`, beta header `advisor-tool-2026-03-01`) on the Claude Messages API, where a faster executor model consults a higher-intelligence advisor model mid-generation.

The explanation is that the request's top-level `max_tokens` does not bound what the advisor writes, and that output is the largest driver of advisor cost. To shrink the bill, the developer has to target the advisor itself. One way is a line in the user message asking the advisor for brief guidance, which is a soft request. The other is a separate `max_tokens` placed inside the advisor tool definition, which sets a hard ceiling on each advisor call.